PreToolUse hooks in Claude Code have been able to satisfy `AskUserQuestion` since version 2.1.85. A hook does this by returning two things together:

```
updatedInput
permissionDecision: "allow"
```

The capability enables headless integrations that collect answers through their own UI and pass them back to Claude Code by way of the hook.